**What's the Python code to approve or reject a paused Managed Agents tool call?**

**Answer:** With the Python SDK, call `client.beta.sessions.events.send`, passing the session ID and a `user.tool_confirmation` event. In Claude Managed Agents (beta), this works for calls whose `evaluated_permission` is `"ask"`. The `tool_use_id` value is the ID of the waiting tool-use event. To approve one call:

```python
client.beta.sessions.events.send(
    "sesn_011CZkZAtmR3yMPDzynEDxu7",
    events=[
        {
            "type": "user.tool_confirmation",
            "tool_use_id": "sevt_011CZkZbMpR8aS3Wtv5Yq2Ln",
            "result": "allow",
        },
    ],
)
```

Rejecting uses the same method with `"result": "deny"`. Include a `deny_message`, which the agent receives in the tool result reporting the rejection:

```python
client.beta.sessions.events.send(
    "sesn_011CZkZAtmR3yMPDzynEDxu7",
    events=[
        {
            "type": "user.tool_confirmation",
            "tool_use_id": "sevt_011CZkZcNqT9bT4Xuw6Zr3Mo",
            "result": "deny",
            "deny_message": "Do not create issues in the production project. Use the staging project.",
        },
    ],
)
```